How you authenticate depends on where you access Claude. Through a cloud platform, the right instructions are that platform's own authentication steps. For code that calls the Claude API and authenticates with a key, the steps to follow are the ones in the Claude Console at platform.claude.com, which produce a Developer API key.